**I administer Claude Code for our company and noticed that a marketplace plugin can be delivered by running a shell command on the developer's machine. Is there a switch for that, or am I stuck with it?**

There is a switch: administrators turn these off with the `disableCommandPluginSources` setting. What you noticed is the `command` plugin source, a type of `marketplace.json` entry in which a locally installed tool produces the plugin directory. Claude Code runs the entry's command when the user installs or updates the plugin, and again once per session. An entry of that type looks like this:

```json
{
  "name": "formatter",
  "source": {
    "source": "command",
    "command": "my-tool claude-plugin-path",
    "timeout": 120
  }
}
```